A data engineer named Tomás keeps a manifest that lists other configuration files, and the list shifts from week to week. He has been editing his Claude Code settings by hand every time a new filename shows up.

A FileChanged hook in Claude Code, which runs when a watched file changes on disk, can maintain the list for him. He names the manifest in the hook's `matcher`. When it changes, his script reads it and returns `watchPaths`, an array of absolute paths, in its JSON output.

The array replaces the current dynamic watch list instead of adding to it, so the script should return every path it still wants watched. Files named in the `matcher` stay watched whatever `watchPaths` holds. Because the matcher also filters which hook groups run, the group handling the discovered files needs an omitted matcher, which matches every watched file.